"We already arranged for nothing to be stored, so the new project is covered too." A developer of a gardening-advice app writes this in a planning ticket. The company set up that arrangement on an older Anthropic organization, and the app is now being built with Claude Opus 5.6 on Claude Models on Google Cloud (Anthropic managed), the Anthropic-run Claude API reached through Google Cloud.

The arrangement is called zero data retention (ZDR), and the ticket is wrong twice over. ZDR held by one Anthropic organization isn't inherited by the organization created for the Google Cloud project. The company has to ask for it by contacting its Anthropic account representative.

Even then, ZDR might not reach every model. Claude Opus 5.6 is one of the Covered Models, a group that requires 30-day data retention unless the organization qualifies to use those models under ZDR.